**Shape of a `data` entry in the Usage and Cost Analytics API**

`data` in Claude's beta Usage and Cost Analytics API is a flat list of rows, ranked by the `order_by` parameter. Every row has its own `starting_at` and `ending_at`, keeps its dimensions in a `group` object, and keeps its metrics in `usage` (usage endpoint) or `cost` (cost endpoint). A combination without usage or cost gets no row. The legacy Usage and Cost API differed: `data` listed time buckets oldest first, empty ones included, and each bucket's `results` entries mixed dimensions and metrics together. Migrated parsers must be rewritten for this.